**We route Claude Code through our own LLM gateway. Do we still need an `apiKeyHelper` script for people to authenticate?**

Not if you set up company sign-in. Anthropic shipped this option for admins in the week of December 14–18, 2026. It is available to organizations that run Claude Code through their own LLM gateway, and admins configure it through device management. Once it is in place, people sign in through the organization's identity provider, with no `apiKeyHelper` script. Anthropic's changelog post dated Dec 19, 2026 named it as one of that week's highlights.